**Where to learn the setup for hosting your own sandbox**

Getting a Claude Managed Agents (beta) agent to execute tool calls on your machines takes three ingredients. You run a program called a worker. You generate its environment key in the Claude Console, unless you are on Claude Models on Google Cloud (Anthropic managed) or Claude Platform on AWS, where the worker relies on platform credentials. You also create a `self_hosted` environment. A single guide handles the environment, the key, and the worker together: the self-hosted sandboxes quickstart.